**Reading `stream-json` output in Claude Code**

`--output-format stream-json`, used with `claude -p` and the required `--verbose` flag, makes Claude Code print one JSON object per line. Other tool calls can appear ahead of the one you are checking. To confirm an MCP tool ran, find the `tool_use` block with the tool's `name`, whose `input` holds the arguments Claude chose, and then the `tool_result` block after it with the server's text. Surrounding fields are removed here:

```text
{"type":"tool_use","name":"mcp__quickstart__roll_dice","input":{"count":3,"sides":20}, ...}
{"type":"tool_result","content":[{"type":"text","text":"Rolled 3d20: [9, 14, 5] total=28"}], ...}
```